**Q: Could missing prices explain why the fiat checks fail in my TRES Finance Ledger Reconciliation report?**

A: They could. The playbook of the TRES Finance plugin's `tres-report-analyzer` skill states that missing pricing causes fiat check gaps, and so it tells Claude to count the False entries in the Has Price? column of the `raw_data` tab. That tab is analyzed only if it is present in the export. On the same tab, Claude filters Slippage (T) and Slippage ($) for non-zero values and reports their count and total. It also looks for patterns among the failures: the same wallet, the same platform or the same asset turning up repeatedly.